Claude 4.5 and earlier models support one kind of thinking in the Claude API: extended thinking, where the developer sets a budget with `thinking: {type: "enabled", budget_tokens: N}`. Adaptive thinking, in which Claude determines how much to reason, isn't available on them. Applications on these models should keep extended thinking for now and migrate to a more recent model in order to get adaptive thinking.